**Uses for AWS's Anthropic model cards**

AWS's Anthropic model cards serve several purposes for Claude on Amazon Bedrock. A card gives the model's inference profile IDs, meaning the prefixed IDs used in requests, along with the regions in which each one works. It may also show regions where the base model ID is accepted with no prefix. For Claude Opus 5.6, the card has the instructions for turning on 30-day data retention, which an account needs unless it is confirmed for zero data retention.